A listener in the email-agent demo of anthropics/claude-agent-sdk-demos may want to show the user something visual, for example a spending chart after it records an expense. The demo's UI State and Components Specification supports this by letting the listener's TypeScript handler return component instances along with its normal result. Nothing else in the result structure changes, and a listener with nothing to display leaves the field out. The field is `components`, an optional `ComponentInstance[]` on `ListenerResult`.

```typescript
return {
  executed: true,
  reason: 'Tracked expense',
  components: [{
    instanceId: `comp_${Date.now()}`,
    componentId: 'spending_chart',
    stateId: 'financial_dashboard'
  }]
};
```